**Say Claude Opus 4.6 hits a blocked commit, or finds files in the working tree that it doesn't recognize. How do I tell it not to bulldoze through?**

Add a rule about obstacles. Anthropic's sample prompt for balancing autonomy and safety on Claude Opus 4.6 closes by forbidding destructive actions as a shortcut, and its two examples match your situations. One is bypassing safety checks, with `--no-verify` named as the example. The other is discarding unfamiliar files, since a file that Claude doesn't recognize may be in-progress work. The wording is short enough to paste in as is:

```text
When encountering obstacles, do not use destructive actions as a shortcut. For example,
don't bypass safety checks (e.g. --no-verify) or discard unfamiliar files that may be
in-progress work.
```